**Is there a UI for watching a Claude Managed Agents session while it runs? Parsing the event stream by hand is slowing down my debugging.**

Yes. Every Managed Agents session has a live trace view in the Anthropic Console, where tool calls and messages stream in real time. The address follows this pattern:

```
https://platform.claude.com/workspaces/{workspace}/agents/sessions/{session_id}
```

Print the link immediately after creating the session so whoever is running the code can click through and watch the agent work. `{session_id}` is the session's `id`. `{workspace}` is the workspace your API key belongs to: `default` if that is the organization's Default workspace, and the workspace's ID in every other case. In TypeScript, given a created `session` and your own `workspace` config value:

```ts
console.log(`https://platform.claude.com/workspaces/${workspace}/agents/sessions/${session.id}`);
```